**From a bare address to a policy entry for EFS**

A bare address such as `anthropic-efs-read@anthropic-storage-us.iam.gserviceaccount.com` isn't yet in the form that a Google Cloud organization policy uses. For customer-owned storage in Enterprise Frontier Safeguards (EFS, a beta feature), put `serviceAccount:` ahead of it:

```text
serviceAccount:anthropic-efs-read@anthropic-storage-us.iam.gserviceaccount.com
```

Do the same for all the required accounts. The place to list them one at a time is the constraint that takes single accounts, `constraints/iam.managed.allowedPolicyMembers`, if it applies to the bucket's project.